A surface-access plan for Claude Enterprise records three things for each group: the surfaces it gets on day one, the ones phased in later, and the reason. Surfaces are the places members use Claude, for example Claude chat, Claude Cowork and Claude Code. The plan also includes a separate list of every group getting Claude Code, because that grant travels with a boundary-configuration task for the platform lead.